Splitting a large Claude Code CLAUDE.md into several files and pulling them back in with `@path` imports makes it tidier, yet saves no context, because every imported file is loaded along with the CLAUDE.md that references it. To actually reduce what loads, instructions relevant to only one area of the codebase need to wait until Claude touches matching files. The feature that provides this on-demand loading is the path-scoped rule, which lives under `.claude/rules/`.